Rafael builds a desktop tool for data analysts that has Claude Code running inside it. He wants his application itself to switch on the policy that permits managed mods only, without asking every customer's administrator to configure it.

Claude Code 2.1.328 (November 19, 2026) added support for this: apps that embed Claude Code can switch on the policy plugin's `allowManagedModsOnly` option. Rafael's tool is such an embedding app, so it can turn the option on once it ships with version 2.1.328 or later.

His choice isn't final, though. An admin's managed settings still win. If a customer's administrator has decided the matter in managed settings, that decision takes precedence over what the embedding app switched on. Rafael should describe the option to customers as his app's choice, which their administrator can override.